A question for Claude is not handed over as a bare string argument in the Anthropic Python SDK. It is wrapped in a dictionary stating who is speaking and what is said, and that dictionary goes into a list. The speaker is the `role` key, the words are the `content` key, and the list is the `messages` argument. The method that sends it to the Claude API is `client.messages.create`, shown here with `claude-opus-5-6`.

```python
client.messages.create(
    model="claude-opus-5-6",
    max_tokens=16000,
    messages=[
        {"role": "user", "content": "What is the capital of France?"}
    ],
)
```